A developer at a game studio has written an onboarding script that reads the member list of the studio's Claude Enterprise organization. It needs a credential, so he writes instructions for the primary owner, who has never made one.

The script takes an Enterprise Admin API key, created in claude.ai. After listing the scopes (permissions) the script needs, the owner follows these steps:

1. Sign in to claude.ai and open API settings at https://claude.ai/admin-settings/api-access, which is **API** under **Organization settings**.
2. Find the **Keys** section.
3. Click **Create key**, give the key a name, and select its scopes.
4. Click **Create**.

One scope adds a step. A key that has `delete:compliance_user_data` also requires clicking **Confirm and create key**.

The owner then copies the secret, which appears in full only once, into the studio's secrets manager. This key works for the studio's organization only.